A chat interface for a recipe-planning agent lets users type follow-ups. After one long run hits its spending limit, the user types "keep going" and the backend gets a 400. Oddly, returning the result of a pantry lookup still succeeds.

This is how a Claude Managed Agents session behaves at its session budget, the spend cap set at creation. At the cap it accepts only settle events, which resolve work already in progress: `user.tool_confirmation`, `user.tool_result`, `user.custom_tool_result` and `user.interrupt`. Anything that starts new work, such as `user.message`, returns a 400 naming that list. The pantry result went through as a `user.custom_tool_result`.

No event resumes the session, including the accepted ones. Only changing or removing the budget does. The backend should keep delivering pending tool results and confirmations, disable the message box on `stop_reason: budget_reached`, and offer a control that raises the cap.